**So `build` succeeded in my Rust service, which I took as proof that the credentials were fine. Then my requests started failing. How can that be with the Anthropic SDK?**

A successful `build` doesn't prove that the Anthropic Rust SDK has a usable credential. In its credential search, which runs when `ANTHROPIC_API_KEY` and `ANTHROPIC_AUTH_TOKEN` are unset, `build` returns `ConfigError::Credentials` if the profile named by `ANTHROPIC_PROFILE` cannot be used. Other problems show up later, as failures of the requests that need a token.

One such problem is missing workload identity variables when there is no active profile to fall back on. Check that `ANTHROPIC_FEDERATION_RULE_ID`, `ANTHROPIC_ORGANIZATION_ID` and either `ANTHROPIC_IDENTITY_TOKEN_FILE` or `ANTHROPIC_IDENTITY_TOKEN` are set.